Listing a group's members through the Compliance API takes a different scope from reading groups themselves, which fall under `read:compliance_org_data`. Group members sit with chats, files, projects, project attachments, sessions, and users. All of these are read with a Compliance Access Key, created in claude.ai, that carries `read:compliance_user_data`. An integration that deletes as well as reads needs `delete:compliance_user_data` on the key in addition.